**What options does `$.ui.open` accept in a Claude Code mod?**

*Quick one: other than `id`, what can I pass when opening a pane?*

There are seven optional fields. `title` sets the tab label shown when more than one pane is open. `focus` asks for keyboard focus. `closeOnEscape` lets the user dismiss the pane with Esc. `holdToasts` holds toast notifications in the terminal while this pane is the one showing. `rows` requests a height above the prompt, and `columns` requests a width beside the transcript. `placement` set to `'full'` asks for the whole terminal in fullscreen rendering; it needs Claude Code v2.1.334 or later and a call made in response to the user's command, prompt, or button press.

```javascript
await $.ui.open({ id: 'hello-tabs', title: 'Hello tabs', closeOnEscape: true })
```

`focus`, `closeOnEscape` and `holdToasts` accept only `true`, so omit them to leave them off.